**We moved our GitHub Actions job to Workload Identity Federation (WIF). What arguments does the Python client need now so it can authenticate?**

None for authentication. Build the client with an empty constructor, and the Anthropic Python SDK takes its federation settings from the job environment: `ANTHROPIC_FEDERATION_RULE_ID`, `ANTHROPIC_ORGANIZATION_ID`, `ANTHROPIC_SERVICE_ACCOUNT_ID`, `ANTHROPIC_WORKSPACE_ID` and `ANTHROPIC_IDENTITY_TOKEN_FILE`.

```python
import anthropic

client = anthropic.Anthropic()

message = client.messages.create(
    model="claude-opus-5-6",
    max_tokens=1024,
    messages=[{"role": "user", "content": "Hello, Claude"}],
)
print(next(block.text for block in message.content if block.type == "text"))
```

The last line prints the first text block in the reply from `claude-opus-5-6`. An earlier workflow step must already have written GitHub's OIDC token to the file that `ANTHROPIC_IDENTITY_TOKEN_FILE` names.